Once a platform team has set up hooks and skills for Claude Code, those pieces need a way to reach the whole organization. Organization-wide distribution of both is handled by plugins together with private marketplaces. A team asking how to get its Claude Code skills or hooks out to everyone in the company should therefore look at plugins and private marketplaces.